The ap-processor skill belongs to Anthropic's Small Business plugin, kept in the GitHub repository anthropics/knowledge-work-plugins. Its intake and extraction reference lists six sources of accounts-payable (AP) documents and ranks them by how clean the data arrives. First is a mail AP label or folder (Gmail or Microsoft 365) or a `bills@` alias. After that come vendor portal notification emails, uploaded PDFs, phone photos of paper, Ramp or Expensify feeds, and vendor statements. Each entry records what Claude receives from that channel and what to watch for.